**`CLAUDE_CODE_RETRY_WATCHDOG_MAX_WAIT_MS`**

`CLAUDE_CODE_RETRY_WATCHDOG_MAX_WAIT_MS` sets the maximum time, in milliseconds, that each API request in Claude Code spends waiting out `429` and `529` capacity errors. It applies when `CLAUDE_CODE_RETRY_WATCHDOG`, which keeps unattended sessions retrying those errors, is set. Left unset, the wait has no limit. The variable requires Claude Code v2.1.295 or later.

```bash
export CLAUDE_CODE_RETRY_WATCHDOG=1
export CLAUDE_CODE_RETRY_WATCHDOG_MAX_WAIT_MS=600000
```